**How do I find out who's in a given workspace and add another person to it? I looked for something like `members.create` in the TypeScript SDK and came up empty.**

The method is named `add`. In the Anthropic TypeScript SDK, workspace members are handled by `client.organization.workspaces.members`, and these two calls start from the workspace ID:

```ts
// GET /v1/organizations/workspaces/{workspace_id}/members -> WorkspaceMembersPage
client.organization.workspaces.members.list(workspaceID, { ...params });

// POST /v1/organizations/workspaces/{workspace_id}/members -> WorkspaceMember
client.organization.workspaces.members.add(workspaceID, { ...params });
```

To see who is in the workspace, call `list`, which sends a GET and returns a `WorkspaceMembersPage`. To add someone, call `add`, which sends a POST to the same members path and returns a `WorkspaceMember`. A params object follows the workspace ID in both calls.